# Worked example: preparing a Linux VM runner for the Agent Proxy

An operator is moving a Claude Code self-hosted runner on a Linux VM behind a self-hosted Agent Proxy (public beta). Sessions run as the runner's user, so she begins with that account.

The runner must be non-root, with no capabilities and no means of gaining privileges. Its user needs a home folder and a `--base-dir` that it can write, but no `sudo` rights or extra groups. She creates the user and the base folder:

```bash
sudo useradd --create-home --user-group --shell /usr/sbin/nologin claude
sudo install -d -o claude -g claude /workspace
```

Had she used Docker, she would have added a user to the example runner image, which runs as root, and started the container with `--cap-drop ALL --security-opt no-new-privileges`.

Next she finds a `.netrc` entry for a package host on the machine image. Sign-ins that shouldn't be sent through the proxy don't belong there, so she removes it. Sessions still need that host, so she saves the sign-in as a credential in a Claude Tag bundle that applies to them. She also confirms that the runner's cloud identity has none of the rights ruled out for protecting the Agent Proxy VM and its disk.

The company's standard image exports `HTTPS_PROXY` for a corporate egress proxy. Runners must reach the Agent Proxy directly, and under the runner egress rule, which limits what runners can reach, that variable stays unset. She removes it.

With the proxy's CA certificates trusted and its address set, she starts the runner. The startup log shows `Every session on this runner goes through the agent proxy at` and then the address.